**One component for the whole self-hosted session lifecycle in TypeScript**

A self-hosted environment for managed-agents sessions has several jobs: polling for work, preparing each session's working directory and skills, executing your tools, and keeping the claimed work item alive until the session finishes. The Anthropic TypeScript SDK bundles all of these jobs in a single beta component, the `EnvironmentWorker`. You get one by calling `client.beta.environments.work.worker({ ... })`, and the module `@anthropic-ai/sdk/helpers/beta/environments` exports `EnvironmentWorker` as well.